Only two Claude models on Anthropic-operated platforms still work while no longer being recommended, the state called Deprecated. One entered it on November 23, 2026 and retires on January 22, 2027: `claude-opus-4-5-20251101`. Microsoft Foundry extends that to February 22, 2027, but only for Azure subscriptions that called the model before January 22, 2027. The second entered the state on June 9, 2026 and has no announced retirement date yet, and it is `claude-mythos-preview`.